**The multi-turn code pattern for Claude on Amazon Bedrock**

The multi-turn pattern in Python starts from an empty list, adds the user's question, gets an answer, stores that answer as an assistant message, adds the follow-up and sends the full list again. It relies on three helpers you define yourself. `client` is the Bedrock client and `model_id` is the model's ID.

```python
def add_user_message(messages, text):
    messages.append({"role": "user", "content": [{"text": text}]})

def add_assistant_message(messages, text):
    messages.append({"role": "assistant", "content": [{"text": text}]})

def chat(messages):
    response = client.converse(modelId=model_id, messages=messages)
    return response["output"]["message"]["content"][0]["text"]

messages = []
add_user_message(messages, "What's 1+1?")
answer = chat(messages)
add_assistant_message(messages, answer)
add_user_message(messages, "And 3 more added to that?")
answer = chat(messages)
print(answer)
```